**Four risks that change when the developer's tool is an agent**

Security leaders already know leaked credentials, compromised dependencies and insider threats. Anthropic's enterprise guide to securing coding agents identifies four agentic risks and describes what is different about each.

The first is *leaked credentials and privilege abuse*. Anything an agent can read, it can leak, and that includes a long-lived AWS access key or a GitHub token. Anything the agent can do, a compromised or overeager agent can misuse. The guide therefore says credentials should be short-lived and scoped to the task or job, not to the developer's full access. Attribution complicates the picture: by default, an agent in Claude Code runs under the identity of the developer who oversees it, and most logs outside Claude Code show only that developer's name. A response team may need to separate agent actions from developer actions.

The second is *unvetted dependencies and extensions*. Agents add dependencies, vetted and unvetted alike, faster than manual processes do, and extensions instruct the agent the moment they connect. Asked to add JSON schema validation, an agent will find a package, add the latest version and have working code in minutes. That speed can be a risk if the agent isn't pointed in the right direction.

The third is *data exfiltration*, the movement of data out of the organization. A network egress allowlist restricts outbound traffic, yet a compromised agent can send data through services the list already permits. Unlike traditional malware, it can try multiple routes that the attacker doesn't have to define in advance.

The fourth is *prompt injection*, presented as the agent counterpart of insider risk. The check moves from social engineering training and reporting paths to the tool call and the network boundary.